A contributor to an open source astronomy tool has built up a private folder of notes that help her AI coding assistant understand the project. She plans to step back next spring and wonders who those notes should belong to.

Skyline, the protein analysis software from the University of Washington's MacCoss Lab, shows one arrangement. Principal developer Brendan MacLean moved all of the AI context he uses with Claude Code into its own repository, pwiz-ai, kept separate from the codebase so it applies across all branches and time points. The pwiz-ai repository is itself an open source artifact. Anthropic's article on MacLean's work describes it as "context that belongs to the project, not any one contributor, and outlasts everyone who built it." The contributor could do likewise by moving her notes into a versioned, open repository owned by the project.